**Removing an external key config**

Getting rid of an external key config in Anthropic's beta Organization API means sending the `DELETE` method to that config's address, `/v1/organizations/external_keys/{external_key_id}`, with the config's ID filled in. The method matters, since a `POST` to the same address would update the config instead. The deleting operation is named Delete External Key.